**We already built our own scheduler for agent jobs. Has anyone actually torn theirs out in favor of the scheduling built into Claude Managed Agents, and what did they say about it?**

Actively AI did. The company built a cross-account agentic search system on Claude Managed Agents that lets sales teams ask things like which accounts to reach out to today. Its customers want those answers refreshed regularly, and Actively AI initially built scheduling infrastructure itself. It then replaced that infrastructure with scheduled deployments, the Managed Agents feature that runs an agent on a cron schedule. By Actively AI's own account, the switch "greatly simplified our stack and improved our product cycles."